A freelance developer ships a video page for a language school, and on some laptops it fails with "WebVideoSDK is not defined" or "ZoomVideo is not defined". The page loads the Zoom Video SDK for Web from a script tag.

The Zoom plugin's Video SDK reference gives two causes. An ad blocker may be blocking the `source.zoom.us` CDN; the fix is to allowlist that domain, or to use a permitted mirror or self-hosted fallback if versions can be kept in sync. An ES module may also load before the SDK script; the fix is a `waitForSDK()` function that polls for the global:

```javascript
function waitForSDK(timeout = 10000) {
  return new Promise((resolve, reject) => {
    if (typeof WebVideoSDK !== 'undefined') {
      resolve();
      return;
    }
    const start = Date.now();
    const check = setInterval(() => {
      if (typeof WebVideoSDK !== 'undefined') {
        clearInterval(check);
        resolve();
      } else if (Date.now() - start > timeout) {
        clearInterval(check);
        reject(new Error('SDK failed to load'));
      }
    }, 100);
  });
}

await waitForSDK();
const ZoomVideo = WebVideoSDK.default;
```